Conceptual guidance and worked golden paths, two items named in a Claude marketplace listing, come bundled with the ability to run Runpod tasks. A user who wants that guidance alongside the official Runpod agent skills and MCP server gets it from the same Anthropic-verified plugin, which is called Runpod.